Retiring a workspace on Claude Platform on AWS, which the platform calls archiving, can be done without writing an API call. So can adding a workspace or updating one. A user who holds the Admin role can use the Claude Console for these tasks, and the AWS Console handles them too. The Admin API is the remaining option for the same create, update and archive operations.